To personalize Anthropic's learning-output-style plugin, a user creates a local copy of it, which the plugin's README calls updating. The README suggests having Claude read https://docs.claude.com/en/docs/claude-code/plugins.md and do the setup. A user who wants the code to stay on the device can disable the plugin, while one who wants the code removed from the device uninstalls it.